**My assumption is that once I connect the Embat plugin to Claude, it can see everything in our Embat account and could even change records. Is that right?**

No, on both counts, according to the plugin's Claude marketplace listing. The plugin's tool is `ask_tellme`, and the listing says that Embat's TellMe "is read-only and inherits your existing permissions, so every reply is scoped to what you can already see." Read-only means TellMe retrieves information and does not alter it. Inherited permissions mean that your own access in Embat sets the boundary: data that you cannot already see falls outside the scope of the replies you receive.